`min_items:` and `max_items:` are the array-level constraints that accompany `Anthropic::ArrayOf[T]`, the typed array of the Claude Ruby SDK's structured outputs models (classes defining the JSON schema for Claude's response). `ArrayOf` holds the element type. The constraints are keywords of the surrounding `required` or `optional` call and are not passed to `ArrayOf`.

```ruby
class FamousNumber < Anthropic::BaseModel
  required :value, Float
end

class Output < Anthropic::BaseModel
  required :numbers, Anthropic::ArrayOf[FamousNumber], min_items: 3, max_items: 5
end
```

This line declares `numbers` as a list of three to five `FamousNumber` objects.